Complex vulnerability patterns that span multiple components might go undetected by traditional scanners, Anthropic says. The company's approach is to scan code in parallel while understanding its context and following data as it flows from file to file, which it compares to the way a skilled security researcher reasons. Anthropic attributes these abilities to Claude Security, whose scans in the Claude.ai app run on Claude Mythos 5.1.